A design agency's Mac administrator is wiring Box into Claude Desktop on third-party inference and needs each MacBook to produce the Box client secret on request.

The tool for this is the client secret helper script, which prints the secret as JSON for Claude Desktop. On macOS he saves it at a path such as `/opt/corp/bin/box-mcp-secret` and marks it executable:

```bash
#!/bin/sh
printf '{"clientSecret":"%s"}' "YOUR_BOX_CLIENT_SECRET"
```

Nothing else may appear on stdout. This version has a weakness: anyone who can read the file can read the secret inside it. If the agency's Macs have a secret store or vault CLI, the script should fetch the secret from there instead. He distributes it through device management into a folder that only administrators can change.